Halfway through connecting Google logins to Claude, a systems administrator at a logistics firm reaches a Google form asking for addresses and identifiers she doesn't have. She starts drafting a ticket to ask Claude's Support team for them.

The ticket is unnecessary. For Claude's Google Workspace single sign-on (SSO), available on Team plans, Enterprise plans, and Console organizations with a parent organization, the ACS URL, the Entity ID, and the SCIM credentials are all provided in the WorkOS setup flow inside the Claude organization's settings. Contacting Support is not how these values are obtained. She should start the SSO setup flow in those settings and leave it open next to the Google Admin console, copying values across as each Google step asks for them. The SCIM credentials matter only where SCIM provisioning is offered: Enterprise plans and eligible Console organizations.